# Forum answer: "Can my dashboard tool hand a chart image to Claude's script?"

**Question.** I use programmatic tool calling on the Claude API with `code_execution_20260120`, so Claude's code calls my `get_dashboard` tool from the code execution container. The tool renders a chart as an image. Can I return it? If not, can the script take a screenshot with the browser toolset instead?

**Answer.** Neither route works.

A `tool_result` that answers a programmatic call accepts only a string or `text` blocks as its `content`. An image block is rejected, and so is a document block or any other non-text type.

The browser use toolset (`browser_toolset_20260801`) cannot be called from code. The `allowed_callers` field, which says who may call a tool, takes only `"direct"` for that toolset. The computer use toolset (`computer_toolset_20260801`) has the same limit, and tools supplied by an MCP connector are also unavailable to scripts.

Return the numbers behind the chart instead:

```json
{
  "type": "tool_result",
  "tool_use_id": "toolu_01",
  "content": "[{\"month\": \"2025-01\", \"signups\": 412}, {\"month\": \"2025-02\", \"signups\": 455}]"
}
```

Claude deserializes this result in code, so machine-readable output such as JSON works best. Spell out the format in the tool's description: a JSON array of objects, `month` as a string, `signups` as an integer. Leave out fields that the analysis does not need, which keeps processing overhead low.

On cost, the feature is priced the same as code execution. The series that you return to the script does not count toward input or output tokens. What counts is the final code execution result and Claude's response.